Tomás is building an admin screen for a language school that shows its uploaded worksheets. The first batch appears, but his "Next" button sends the number 2 as the page, and he suspects that this is the wrong approach.

The Claude API's List Files endpoint, `GET /v1/files`, pages with an opaque cursor instead of page numbers. A cursor is a string that the API hands back to be passed along unchanged. Each list response includes `next_page`, whose value is prefixed `page_`. Supplying that value as the `?page=` query parameter fetches the following page. When `next_page` is null, there are no more results, and Tomás can disable the button.

```bash
curl "https://api.anthropic.com/v1/files?page=$NEXT_PAGE" \
    -H 'anthropic-version: 2026-10-21' \
    -H "Authorization: Bearer $ANTHROPIC_API_KEY"
```

Here `$NEXT_PAGE` holds the `next_page` value from the prior response. The `page` parameter cannot be combined with `ids[]`, which always yields a single page.